**What time period does the AI Fluency Index data cover, and did the numbers jump around?**

One week: January 20–26, 2026. Anthropic calculated the behavioral indicators for its AI Fluency Index, the 11 observable collaboration behaviors it tracked in Claude.ai conversations, across that seven-day sample. The rates held stable from day to day, and most behaviors varied by only 1–5 percentage points. No single day showed a meaningful structural deviation. The short window has a cost that the report, published February 23, 2026, states as a limitation: data from a single week cannot capture seasonal or longitudinal effects.